# Spot the mistake: four half-finished migrations to Claude Fable 5.2

Each developer below changed a Messages API agent from `claude-opus-5` to `claude-fable-5-2` and left one problem behind.

**A.** Priya kept `tool_choice` set to `any` so that a tool always runs.

**B.** Marco uses the advisor tool (beta), which lets the executor model consult a second model. He updated the executor and left the advisor's `model` at `claude-opus-5`.

**C.** Lena's tool-use loop filters out `thinking` blocks with no visible content before sending tool results.

**D.** Sam's interface prints `text` blocks to show what the agent says between tool calls.

## Answers

**A.** Forced tool choice, meaning `any` or `tool`, works on Claude Opus 5 and Claude Opus 4.8 but returns a 400 error on Claude Fable 5.2. Priya can switch to `auto`, add an explicit instruction and mark tools `strict: true`, or she can use JSON outputs. In an organization with customer-managed encryption keys, Claude Fable 5.2 offers neither strict tool use nor JSON outputs, and the fix there is `auto`, the instruction and tool input validation in code.

**B.** The advisor carries its own model ID. It must become `claude-fable-5-2` or `claude-mythos-5-2` in the same change as the executor.

**C.** Emptiness is no reason to discard a block. With Claude Fable 5.2, all `thinking` blocks return unmodified on each turn, and in Lena's loop they travel along with the tool results.

**D.** Claude Opus 5 and Claude Opus 4.8 put that narration in `text` blocks, but Claude Fable 5.2 puts it in `thinking` blocks. Sam should set `thinking.display` to `"updates"` (beta) or `"summarized"` and render the `thinking` blocks that aren't empty.